"Epic and Child Issue Management" is scenario 4 of the integration tests in `prompts/canopy/BUILD_PLAN.md`, which specifies the Canopy project management app in the archived anthropics/riv2025-long-horizon-coding-agent-demo repository. An epic is an issue that other issues attach to as children. The scenario links a story and a bug to a sample epic through the Epic field, then expects the epic's detail panel to list the child issues with progress, showing 33% if 1 of 3 is Done. In the Roadmap view, the epic must appear as a timeline bar that reflects its dates.